Support engineers at an online furniture store click the links that their returns-handling agent logs, and each one opens a "Session not found" page. The agent runs on Claude Managed Agents, and the sessions do exist.

The cause is the workspace segment of the Anthropic Console trace link. The code hardcodes `default` in `https://platform.claude.com/workspaces/{workspace}/agents/sessions/{session_id}`, but these sessions live in another workspace. A `default` link to such a session lands on "Session not found", and the Console does not redirect automatically.

For a link already logged, the **Search workspaces** button on that page locates the session. For future links, the code should replace `default` with the ID of the workspace that the API key belongs to, which is visible in the Console URL bar.